Turning on command sandboxing and setting network restrictions from Python Agent SDK code is done with a dictionary that has seven declared keys: `enabled`, `autoAllowBashIfSandboxed`, `excludedCommands`, `allowUnsandboxedCommands`, `network`, `ignoreViolations` and `enableWeakerNestedSandbox`. Network rules go under `network` as a `SandboxNetworkConfig`, and violations to ignore go under `ignoreViolations` as a `SandboxIgnoreViolations`; each is `None` unless set. The type describing this dictionary is `SandboxSettings`, a `TypedDict` with `total=False`.

```python
from claude_agent_sdk import ClaudeAgentOptions

options = ClaudeAgentOptions(
    sandbox={"enabled": True, "network": {"allowLocalBinding": True}}
)
```